**When is it safe to drop old messages under threshold compaction with async tools?**

I'm using `compact_20260112` on the Claude Messages API. One `compaction` block came back with `content` set to `null`, and I'm also holding old messages because an async call was running at an earlier block.

**Answer:** A `null` value means no summary was generated. The API ignores that block and nothing was compacted, so the original messages must stay.

You can let go of the history at a later `compaction` block that has a summary and at which no call was running, meaning no call's latest result before it had `status: "running"`. Everything ahead of that block can be dropped. Doing so also undoes any `tool_addition` or `tool_removal` block in the dropped messages, so check which tool changes they contained.